Client-side direct execution, where an application runs Claude's code locally to call its own functions, is one implementation of the programmatic tool calling pattern. It is the approach to use when three conditions hold: the application can safely run arbitrary code, the developer wants the smallest implementation, and Anthropic's managed offering on the Claude API doesn't fit the developer's needs.